**A completed run that skipped a stage**

A workflow run in the Claude Managed Agents beta can complete without ever starting one of its declared stages. Progress code for these runs, which execute agent-written multi-agent programs, should tolerate that. It should also accept two or more stages open together and a stage that was never declared. The pattern of sequential stages, in declared order and without repeats, carries no API guarantee. The declared list to compare against is `phases` on `workflow_run.created`.